A Claude Consumption Unit (CCU) is the billing unit for Claude in Microsoft Foundry. It denominates usage and does not work as a prepaid credit. A customer holds no CCU balance that is drawn down as requests are made, and a customer makes no CCU commitment. The units describe what was consumed, and that consumption is invoiced afterward on the Azure bill.